# How to display a resumed stream without duplicate text

This guide is for applications that stream long Claude API responses to a screen with Resumable Messages (beta, header `resumption-2026-10-08`). The feature pauses a long turn and returns a resumption token, which a later request sends back so that the turn continues.

**1. Expect repeated output.** When a turn pauses partway through a block, the resuming request's stream sends that unfinished block again from its beginning. The repeated portion is marked `replayed: true`.

**2. Separate the display from the data.** On screen, skip whatever the reader has already seen. When you assemble the block, use every delta, including the replayed ones. The skipping belongs to the display only.

**3. Resume only while you can.** After each response, look in `stop_details` for a token of type `available`, and stop sending resuming requests when there is none. A response that stops at `end_turn` or `tool_use` has no `resumption` field to read.

**4. Handle a final stop inside a block.** The last response can end partway through a block. That block is then absent from `content`, and `content` may even be empty. The partial output is still reachable, either in the `incomplete_content` field or in the stream events of that block.

**5. Check for a refusal first.** Showing that partial output is allowed for any stop except `refusal`. A refused response also carries a second restriction: don't run its tool calls.